Someone who wants to look up or act on private-markets records from Claude, such as fund offerings, investor contacts, subscriptions, positions or documents, can find a plugin listed for that purpose on the Claude marketplace. It is the Juniper Square plugin, whose page sits at claude.com/marketplace/plugins/juniper-square. In the listing's own words, Juniper Square is "the operating system for the private markets."